close-month, the month-end skill in Anthropic's small-business plugin, gives Claude this instruction for the final close packet: "Merge, do not staple." The results of the close and the forecast are combined into one packet that reads in a set order: what the month was, what the books say, what the next 90 days look like off those books, and what is still open.